**`file_utils.extract_file_ids()` in the Skills cookbook**

`extract_file_ids(response)` is a helper in `file_utils.py`, part of the Skills cookbook in anthropics/claude-cookbooks. It pulls file IDs out of a Skills response and handles the beta response structure, which the cookbook's CLAUDE.md says differs from the standard Messages API. The IDs sit at `bash_code_execution_tool_result.content.content[0].file_id`. The same module also provides `download_all_files`.

```python
from file_utils import extract_file_ids, download_all_files
file_ids = extract_file_ids(response)
```